**Worked example: mapping a team's tools to the design plugin**

Consider a design team that draws its screens in Sketch, talks in Microsoft Teams and collects customer comments in Intercom. It installs the design plugin from Anthropic's knowledge-work-plugins repository:

```bash
claude plugin marketplace add anthropics/knowledge-work-plugins
claude plugin install design@knowledge-work-plugins
```

The plugin's files refer to tools with placeholders in the form `~~category`, each of which means whatever tool the user connects in that category through an MCP server. The team checks its three tools against the plugin's CONNECTORS.md file.

**Sketch.** The matching placeholder is `~~design tool`, which might mean Figma, Sketch or any other design tool with an MCP server. Figma is the server that the plugin includes. Sketch is one of the other options, listed with Adobe XD and Framer, so the team would connect an MCP server for Sketch.

**Microsoft Teams.** This tool belongs under `~~chat`. The plugin's included chat server is Slack, and Microsoft Teams is named as the other option. Here too the team's choice differs from the included server.

**Intercom.** Customer comments fall under `~~user feedback`, where Intercom is the included MCP server. Had the team used Productboard, Canny, UserVoice or Dovetail, it would have found that product among the other options for the category.

The result is one tool with an included server (Intercom) and two listed alternatives (Sketch and Microsoft Teams). Once they are connected, `~~design tool` stands for Sketch, `~~chat` for Microsoft Teams and `~~user feedback` for Intercom.